**`BetaToolRunner.setMessagesParams()`**

`setMessagesParams()` updates the conversation parameters of a `BetaToolRunner`, the beta tool runner in the Anthropic TypeScript SDK. It accepts either a new parameters object or a mutator function, which receives the previous parameters and returns the new ones. One restriction applies: `system` and `tools` cannot change during a run unless the runner was created with `thread: false`.

```ts
// Direct parameter update
runner.setMessagesParams({
  ...runner.params,
  model: 'claude-haiku-5-5',
  max_tokens: 500,
});

// Using mutator function
runner.setMessagesParams((prevParams) => ({
  ...prevParams,
  max_tokens: prevParams.max_tokens * 2,
}));
```